Anyone who wants to search, analyze and act on recruiting data from within Claude can use the Ashby plugin. It links the ATS, or applicant tracking system, data held in Ashby to Claude. The plugin's page in the Claude marketplace, at claude.com/marketplace/plugins/ashby, sums it up with the line "Search, analyze, and act on your recruiting data".